An observability engineer has two piles of records about his team's Claude Code use: OpenTelemetry events in a dashboard, and lines written by a logging script that runs around tool calls. He has been matching them by timestamp, and busy sessions produce wrong pairs.

His script is a Claude Code hook, a handler that runs automatically at set points in a session and receives JSON about the event. That JSON carries `prompt_id`, a UUID identifying the user prompt currently being processed, for example `"550e8400-e29b-41d4-a716-446655440000"`. The value matches the `prompt.id` attribute on OpenTelemetry events, so writing it into each log line gives him an exact key for joining hook output to telemetry.

The field is absent until the first user input, so the script should tolerate a missing value:

```python
import json, sys

prompt_id = json.load(sys.stdin).get("prompt_id")
```